**Q: If someone never gets a leave time recorded, I'm guessing the Zoom plugin's sample attendance report just uses the meeting's end time for them?**

Yes. After a meeting ends, `processMeetingRecords` in the Zoom plugin's meeting-events example (anthropics/knowledge-work-plugins) builds an attendance report with the meeting ID, topic, duration in minutes and total participant count. Each participant appears with name, email, join time and leave time, and a missing leave time falls back to the meeting's end time. The function prints the report as JSON and then deletes the meeting's in-memory state.

```javascript
const attendanceReport = {
  meeting_id: meetingId,
  topic: state.topic,
  duration_minutes: state.duration,
  total_participants: state.participants.length,
  participants: state.participants.map(p => ({
    name: p.user_name,
    email: p.email,
    joined: p.join_time,
    left: p.leave_time || state.end_time
  }))
};

meetingState.delete(meetingId);
```